# What happens when you leave a field out

Short request bodies in Claude Managed Agents (beta, `managed-agents-2026-04-01`) rely on defaults. This table collects them for an agent's multi-agent settings and for a repository mounted into a session.

| Omitted setting | Where it belongs | Result |
| --- | --- | --- |
| `workflows` | agent's `multiagent` | enabled |
| `subagents` | agent's `multiagent` | enabled |
| `advisor` | agent's `multiagent` | disabled |
| `inline_agents` | enabled `workflows` or `subagents` | enabled |
| `mount_path` | session's `github_repository` resource | `/workspace/<repo-name>` |
| `checkout` | session's `github_repository` resource | the repository's default branch |

The first four rows apply to a config of the form `{type: "multiagent_20261001", workflows?, subagents?, advisor?}`, in which every member is set to `{type: "enabled"}` or `{type: "disabled"}`. An agent created earlier may carry the older `coordinator` type instead. Because two members start out enabled, switching one off takes an explicit setting:

```json
"multiagent": {
  "type": "multiagent_20261001",
  "workflows": { "type": "disabled" }
}
```

This config leaves `subagents` on and `advisor` off.

Some values have no fallback. An `advisor` that you enable needs its `model`. A `github_repository` entry in the session's `resources` needs its `url` and its `authorization_token` (`ghp_...`), and only `mount_path` and `checkout` (for example `{"type": "branch", "name": "main"}`) can be skipped.

One override depends on a second field. Setting `inline_agents` to `{type: "disabled"}` returns a 400 if the `predefined_agents` list beside it, the optional list of existing agents, is empty.